A Claude API request that sends 200,050 tokens of input can report a count of just 50. That happens with prompt caching when a 200k-token document is cached and a 50-token question follows it. To recover the full figure, add the tokens read from cache, the tokens written to cache, and the remainder:

```text
total_input_tokens = cache_read_input_tokens + cache_creation_input_tokens + input_tokens
```

The small number is `input_tokens`, which covers only what comes after the last cache breakpoint.